**I found an incident thread called INC-2008 in Anthropic's On-Call Kit repo, with an engineer named Priya Shah. Is that a real Anthropic outage?**

No. The file `test-fixtures/corpus/threads/INC-2008.md` in the anthropics/oncall-kit GitHub repository belongs to a corpus of incident threads kept as test fixtures, and its heading says so outright: "INC-2008 — 2026-06-11 (FICTIONAL — test fixture)". Priya Shah, the June 11, 2026 date, the 11:17 alert and the resolution 37 minutes later are all made up. The repository is a reference implementation, not maintained and not accepting contributions, for putting Claude in a team's incident channel. Nothing in the thread should be cited as an account of something that happened.